`mcp_servers` belongs to the agent and `vault_ids` belongs to the session in Claude Managed Agents (beta). The first declares MCP servers in CreateAgent, with a maximum of 20 entries whose names must be unique:

```json
"mcp_servers": [
  { "type": "url", "name": "github", "url": "https://api.githubcopilot.com/mcp/" }
]
```

The second is an optional CreateSession array that attaches vault credentials, which cover MCP auth and environment variables:

```json
"vault_ids": ["vlt_abc123"]
```